**Q: Claude add-in in Word, company uses Vertex AI. Microsoft login or Google login?**

Google. Vertex AI direct is the connection path in which Claude for Microsoft 365 (the add-in for Excel, PowerPoint, Word, and Outlook) calls Google Cloud Vertex AI directly. On this path you sign in with the Google account that your admin authorized via the Google OAuth client created during setup. After authenticating through Google OAuth, the add-in reads the configuration your admin provisioned and calls Vertex AI itself. This differs from Bedrock direct, where the sign-in uses your Microsoft work account.